A masked number like `****1234`, four asterisks followed by trailing digits, is how Schwab displays an account, but it cannot be passed to a Schwab tool. According to the Claude for Financial Advisors plugin's rules for reading Schwab, Claude passes a different value that arrives together with the masked number. That value lasts for one conversation only and must never appear in a returned field. Schwab calls it the `accountKey`.